**Thinking under zero data retention**

Thinking, the Claude Platform feature in which Claude works through a problem before answering, is eligible for zero data retention (ZDR). The eligibility comes with a qualification: restrictions apply to Covered Models. "Eligible" is therefore not the whole picture when the model in use is one of the Covered Models.